Getting started with managing Claude Enterprise plugins from one's own tools or release pipeline begins with the organization's primary owner. That person opens Organization settings > API and creates a key there. According to Anthropic, the key to create for the Plugins API is an Enterprise Admin API key, so an admin at an eligible organization asks the primary owner to take this first step.